A nonprofit's status board shows "0 failing controls" for one of its organizations, and the team is pleased until someone reads the logs. The request had come back not found, the code retried in a tight loop, and it finally substituted an empty list. The board calls the Compliance API's Security posture results endpoint, `GET /v1/compliance/organizations/{organization_id}/security_posture`.

A 404 `not_found_error` from this endpoint says nothing about how many controls fail. The board should display "no result" for that organization and should not retry immediately. Parsing the error body will not reveal the cause, because all 404 responses have an identical body, and a path that does not exist gets that body too. A mistyped URL, or an attempt at a summary subresource (the endpoint has none), looks the same as an organization that cannot be read. Check the path, the ID, and the key's coverage separately.